A maintainer reviewing a colleague's virtual camera code wants to check when frame sending should begin, when it should end, and when the sender pointer should be dropped. The "Send Raw Video" example in the Zoom plugin of Anthropic's knowledge-work-plugins repository ties each step to a Zoom Video SDK callback on Windows.

`onStartSend` sets `m_sending`, a `std::atomic<bool>`, and launches a `std::thread` that runs the send loop. `onStopSend` clears the flag and joins the thread, and the destructor does the same. `onUninitialized` sets the stored `IZoomVideoSDKVideoSender` pointer to `nullptr`.

```cpp
void VideoSource::onStartSend() {
    m_sending = true;
    m_sendThread = std::thread(&VideoSource::SendLoop, this);
}

void VideoSource::onStopSend() {
    m_sending = false;
    if (m_sendThread.joinable()) {
        m_sendThread.join();
    }
}

void VideoSource::onUninitialized() {
    m_sender = nullptr;
}
```